A sales analyst built a Plugin that she owns herself, broke it with a recent change, and asked the company's administrator to put the older build back. The administrator sends the same request he uses for company-wide tools and receives HTTP 403.

That request goes to the Update Plugin endpoint of the Claude Plugins API, `POST /v1/organizations/plugins/{plugin_id}`, which changes the stored version served to members. It works only on organization-owned Plugins. A member-owned Plugin cannot be updated there, and the attempt returns 403. For an organization-owned Plugin, the Plugin object shows this owner:

```json
"owner": {
  "type": "organization"
}
```

On Plugins it does apply to, the endpoint pins the served version, which cannot currently be undone. The Plugins API is for Claude Enterprise organizations only, and not for those with HIPAA readiness enabled.